**This line has been in our Go service forever. On v1 of the Anthropic SDK it only logged a warning, so it's harmless to leave, right?**

```go
client := anthropic.NewClient(
	option.WithAPIKey(apiKey),
	option.WithProfile("work"),
)
```

Not on v2. Go SDK v1 sent the API key and logged that warning, but in v2 (API version `2026-10-21`) every request from this client fails. `NewClient` returns no error, so you won't notice until the first call.

Five options supply a credential: `option.WithAPIKey`, `option.WithAuthToken`, `option.WithConfig`, `option.WithProfile` and `option.WithFederationTokenProvider`. Passing any two of them to `NewClient` is an error. To keep the behavior you had on v1, where the key went out, pass only the key:

```go
client := anthropic.NewClient(option.WithAPIKey(apiKey))
```